How can the team behind a code-review bot tell whether its reuse of repeated input is healthy? They have a percentage on a dashboard and nothing to compare it with.

Anthropic's figures for prompt caching on Claude Platform give reference points for the share of input read from the cache:

| Measure | Figure |
| --- | --- |
| Median agent loop, over a full day of real traffic | 84% |
| Top 10% of agent loops, coding or not | 94% or more |
| Level below which to look for something breaking the cache | about 80% |

Deep in a task, a well-built loop pays full price on under 1% of its input. A bot reading 90% from the cache is above the median, while one at 70% needs an investigation into what breaks its cache.